`thinking-binding-controls-2026-08-01` is the Claude API beta header under which `input_transformations` received its second entry type on September 14, 2026. The new type, `thinking_mismatch_allowed`, names a thinking block that failed the prefix check but reached the model unchanged, because the API did not enforce the check on that request. Logging these entries reveals edits to `system`, `tools`, or earlier messages before you enforce the check with `prefix_mismatch_behavior`.